**The layout of a Program.cs file that calls Claude**

A C# console program built on Anthropic's official C# SDK has three regions, and their order matters to the compiler. First come the `using` lines. Next come the top-level statements, which are executable code written directly in the file with no enclosing class. Any type definitions come last.

```csharp
using System;
using Anthropic;
using Anthropic.Models.Messages;

AnthropicClient client = new();

var message = await client.Messages.Create(new MessageCreateParams
{
    Model = "claude-opus-5-6",
    MaxTokens = 1024,
    Messages = [ new UserMessageParam { Content = "Hello, Claude" } ],
});

Console.WriteLine(message);

// record, class and struct definitions go here
```

This is the smallest non-beta request to the Claude API. It names a model, sets `MaxTokens`, sends one user message and prints the response object.

Nothing belongs above the `using` lines when an existing `.csproj` compiles the file. A `#!/usr/bin/env dotnet` shebang and a `#:package Anthropic@*` directive come from .NET file-based apps, and in a `.csproj` build they produce `CS1024: Preprocessor directive expected`.

How many `using` lines you need depends on the project. Anthropic's C# examples are written for projects with `ImplicitUsings` switched on, as `dotnet new console` leaves them. When the `.csproj` lacks `<ImplicitUsings>enable</ImplicitUsings>`, write out the namespaces that the code relies on, such as `System.Linq`, `System.Collections.Generic`, `System.Threading.Tasks` and `System.IO`.

The bottom region is governed by error CS8803, "top-level statements must precede type declarations". A `record`, `class` or `struct` placed above the line that creates the `AnthropicClient` triggers it. Moving the definition below the final top-level statement, here `Console.WriteLine(message);`, clears the error.